An online furniture shop wants a manager to click yes or no before its agent issues a refund. The agent has stopped and is waiting, and the developer needs to pass the click along.

In Claude Managed Agents (beta), a paused tool call is answered with a `user.tool_confirmation` event. Its `tool_use_id` is the ID of the tool use event that paused, and its `result` is `"allow"` or `"deny"`. In TypeScript, with `call` as that event and `approved` as the manager's answer:

```typescript
await client.beta.sessions.events.send(session.id, {
  events: [{
    type: "user.tool_confirmation",
    tool_use_id: call.id,
    result: approved ? "allow" : "deny"
  }]
});
```

The field is `tool_use_id` even when the refund is a custom tool that the shop runs itself. Permission policies on custom tools need `@anthropic-ai/sdk` 1.19.0 or later.